**Q: I assumed Claude's ChEMBL integration was a small sample or some old frozen copy of the database. How much data is really behind it?**

That assumption is mistaken. The ChEMBL connector links Claude to the most recent version of ChEMBL, the open-access drug discovery database maintained by the European Bioinformatics Institute (EMBL-EBI). ChEMBL holds over 2 million bioactive compounds and 15+ million activity measurements, with data drawn from 76,000+ scientific publications. At that scale it serves computational drug discovery, target identification and pharmaceutical research, and those are the records Claude queries when you ask it about compounds or targets through the connector.